# Questions about MCP skills in the Claude Desktop app

MCP skills are skills that an MCP server provides to Claude Code together with its tools. These answers cover Claude Code sessions started from the Desktop app.

**Which Desktop sessions support them?**
Local sessions you start in the Desktop app do, and so do cloud sessions started there. Cloud sessions begun at claude.ai/code or in the mobile app qualify as well, along with the VS Code extension and a terminal, including one in a JetBrains IDE.

**Does every cloud session qualify?**
No. Sessions started with `claude --cloud` or from Slack are unsupported, as are scheduled tasks, claude.ai project threads, and self-hosted environments.

**Which servers can't supply skills in the Desktop app?**
Three kinds can't: Desktop extensions, servers from `claude_desktop_config.json`, and claude.ai connectors when the session runs over SSH or in WSL.

**Why might a Directory connector's skill not load yet?**
For third-party Directory connectors added on claude.ai, Anthropic runs a security scan on each skill version. The version can load only once the scan finishes, and failing it blocks the version. In some organizations, including those with zero data retention or customer-managed encryption keys, connector skills load without a scan after an Owner turns on **Skills over MCP**.

**Can organization settings remove support?**
They can. With HIPAA enabled, MCP skills aren't supported, and with zero data retention they aren't supported in cloud sessions. Some other organizations, including those with customer-managed encryption keys, can't use connector skills in Desktop app or cloud sessions. On a cloud provider, the administrator decides instead.